**Q: Show me the exact shape for manually caching a Claude system prompt in Python. Does `cache_control` wrap the block or go inside it?**

It goes inside. For manual prompt caching in the Claude API, `cache_control` is a key of the content block you want cached, at the same level as `type` and `text`. A system prompt therefore changes from a string into a list of blocks:

```python
import anthropic

client = anthropic.Anthropic()
response = client.messages.create(
    model="claude-opus-5-6",
    max_tokens=16000,
    system=[{
        "type": "text",
        "text": "You are an expert on this large document...",
        "cache_control": {"type": "ephemeral"},
    }],
    messages=[{"role": "user", "content": "Summarize the key points"}],
)
```

Written without a `ttl` key, that entry has the default time-to-live of 5 minutes. Manual placement is meant for fine-grained control; the recommended default is automatic caching through a top-level `cache_control` argument.